**One rule for a mixed bag of add-ons**

Sam runs a two-person video studio and wants a single rule for deciding how to handle the third-party helpers his partner keeps adding to their AI assistant. So far the rule is "read the reviews first."

These helpers are local Model Context Protocol (MCP) servers, processes running on the studio's own machines. The guiding principle is to treat a third-party local server as untrusted code with exactly the privileges you hand it, and to hand it as few as possible.

Two activities follow, and they do different jobs. Vetting, or checking what you install and who published it, reduces the odds of a bad trust decision. Containment, or running the server in a container, sandbox or virtual machine (VM), decides what a bad decision costs. Sam's rule covers only vetting, and no check proves what a server will do, so he needs both.